Creating, getting, listing and updating are the four operations named in the tools that Claude is given for nCino loans, and the same four appear for loan applications. For creation there are `ncino_mortgage_create_loan` and `ncino_mortgage_create_loan_application`; for retrieval, `ncino_mortgage_get_loan` and `ncino_mortgage_get_loan_application`; for listing, `ncino_mortgage_list_loans` and `ncino_mortgage_list_loan_applications`; and for updates, `ncino_mortgage_update_loan` and `ncino_mortgage_update_loan_application`. These eight tools belong to nCino Mortgage LO MCP, a Claude marketplace plugin for loan officers.